An app that needs Zoom Quality of Service telemetry does not have to keep polling for it. According to the rate-limits reference of the Zoom plugin in Anthropic's knowledge-work-plugins repository, the data can arrive by push, 4-6 times per minute, over webhooks/WebSocket, which lessens reliance on polling the Reports API. The push-based service it recommends for this purpose is QSS.